`system_:` is the keyword that carries the system prompt when the Ruby SDK creates a Claude Managed Agents agent, and its trailing underscore avoids shadowing `Kernel#system`. In the minimal `client.beta.agents.create` call below it appears next to `model:`, whose ID is written as the Symbol `:"claude-opus-5-6"`. The `tools:` entry selects the `auto` permission policy, under which a tool call can pause for approval, and disables both web tools.

```ruby
agent = client.beta.agents.create(
  name: "Coding Assistant",
  model: :"claude-opus-5-6",
  system_: "You are a helpful coding assistant.",
  tools: [
    {
      type: "agent_toolset_20260401",
      default_config: {permission_policy: {type: "auto"}},
      configs: [
        {name: "web_fetch", enabled: false},
        {name: "web_search", enabled: false}
      ]
    }
  ]
)
```